**Design note: keeping a copy of project tags current**

*Context.* We mirror Claude Enterprise projects through the Compliance API and want each project's tags in the mirror. A project is a bundle of related chats, custom instructions, knowledge base content, and attached files or text documents. A tag pairs a key with a value, as in `{"cost_code": "CC-4410"}`. Four endpoints cover projects: List projects, Get project details, List project attachments, and Get project document content. Projects in the new projects experience, whose work Claude runs in remote sessions, come back from the same endpoints.

*Decision 1: fetch details per project.* List projects omits tags. The `tags` object comes from Get project details, so the job lists projects and then requests details for each one.

*Decision 2: store `{}` as returned.* `tags` is never `null`. An empty object appears in cases such as a deleted project or an organization that isn't eligible for tags.

*Decision 3: retry on 503.* When the API can't read a project's tags, the request fails with a 503 error. The job retries with backoff and does not record the project as untagged.

*Decision 4: trigger refreshes from the Activity Feed.* Editing a tag might leave `updated_at` untouched, so a timestamp comparison can miss the edit. The job reads `claude_project_tags_updated` activities instead.

*Consequence.* That activity names only the IDs of the tag keys that changed. It never includes a key's text or a value, so the job calls Get project details again for current values. Reading a key's text by its ID takes an Enterprise Admin API key with the `read:project_tags` scope.